Kenji is building a presentation-coaching tool and needs both the meeting's sound and a speaker's picture from Zoom. Raw recording is already switched on in his bot, and he wants to see how each stream is attached and where the picture size is set.

The `RecordingSession::start()` sample in the Zoom plugin's Meeting SDK Bot (Linux) guide (anthropics/knowledge-work-plugins) uses a different object for each stream:

```cpp
audioHelper = GetAudioRawdataHelper();
audioHelper->subscribe(&audioDelegate, true);

createRenderer(&videoRenderer, &videoDelegate);
videoRenderer->setRawDataResolution(ZoomSDKResolution_720P);
videoRenderer->subscribe(activeUserId, RAW_DATA_TYPE_VIDEO);
```

Audio goes through `GetAudioRawdataHelper()`, whose result is stored as an `IZoomSDKAudioRawDataHelper*`, and is subscribed with the audio delegate, the bot's own object that receives the data. Video goes through an `IZoomSDKRenderer` made by `createRenderer`. The sample sets the resolution to 720P first and then subscribes by user ID. In the class, `activeUserId` is a `uint32_t` member initialized to 0.